**Q: One role came back as `unknown` when I listed roles for a connector. How do I find out what it really grants?**

Take two steps. First, request the same page again from the List Connector RBAC Roles endpoint (`GET /v1/organizations/connectors/{connector_id}/rbac_roles`, in the beta Connectors API for Claude Enterprise organizations). If the entry still shows `permission: "unknown"`, list that role's permissions with the List RBAC Role Permissions endpoint; the entry's `rbac_role_id` tells you which role to look up.

That second endpoint needs one of its own scopes, such as `read:org_audit`, so check what your key holds. Until you have an answer, don't treat the role as `blocked`, because `unknown` only means that its access was not determined.